**Troubleshooting: moving an existing Claude request into a batch (Java SDK)**

These entries cover problems that come up when a working Messages API call is moved to the Message Batches API, which processes requests asynchronously.

**"My `MessageCreateParams` object doesn't fit `.params(...)`."**
`Request.Builder.params(...)` takes a single type, `BatchCreateParams.Request.Params`. Rebuild the request with that class. Its builder offers the same methods, among them `.model()`, `.maxTokens()`, `.addUserMessage()` and `.addTool()`.

```java
BatchCreateParams.Request.builder()
    .customId("request-1")
    .params(BatchCreateParams.Request.Params.builder()
        .model("claude-opus-5-6")
        .maxTokens(16000L)
        .addUserMessage("Summarize climate change impacts")
        .build())
    .build();
```

**"The builder has a method for the option, so can I set it?"**
Not necessarily. Four settings are off limits in a batch request: `stream`, `speed`, `fallbacks` and `max_tokens: 0`. The restriction holds even where the Java builder exposes a matching method, so code that compiles can still describe a request that a batch does not allow. Remove these settings when porting.

**"My request uses tools. Is that the problem?"**
Tools in general work in batches, as do vision, caching and most other Messages API features. Async tools are the exception. A batch request can't include the wait tool, and it can't put `status` on a `tool_result`. Check the tool list and any tool results in the conversation for those two items.

**"A request came back as errored. Where is the detail?"**
For each `MessageBatchIndividualResponse`, here named `response`, call the `errored()` accessor on `result()` and then call `error()` twice:

```java
response.result().errored().ifPresent(failed ->
    System.out.println(response.customId() + ": " + failed.error().error()));
```

Printing `customId()` beside the error identifies which request to fix.